**Q: We run Claude through Amazon Bedrock from Java, and I always assumed the Bedrock client couldn't count tokens. Has that changed?**

It has. Version 3.24.0 of the Anthropic Java SDK, released on 2026-12-16, added support for token counting on the Bedrock client, so upgrading to 3.24.0 or later gives you that capability.

Another Bedrock change shipped on the same date in the preceding release: version 3.23.0 (also 2026-12-16) added IAM user and root user caller types for Amazon Bedrock. Since both versions carry the same date, go by version number. 3.23.0 has the caller types, and 3.24.0 is the one that added token counting.